A version identifier showing up where a title was expected means that the title of an older version is no longer retained; in the Claude Compliance API's `GET /v1/compliance/apps/code/artifacts`, `versions[].name` uses that fallback. The current title of the Artifact has no such fallback: it is a title, possibly a default one, or null. It stays available for Claude Docs and Claude Sheets, whose `versions` array is empty, and need not match the published version's title or a Doc's first exported heading. It is the Artifact's top-level `name` field.